A plant manager finishes setup without a firm overhead figure, having given only an estimate from last year's budget. He wants to pass the list of unfinished items to his finance lead and asks whether the estimate itself will be printed on it.

In the Claude for Manufacturing plugin, that list is the gaps list, the record of what is still missing after onboarding. It carries rate names, never values. An entry for his situation reads:

*"burden rate — not confirmed, quote-build is running on a placeholder"*

The entry names the rate, gives its status, and notes that the `quote-build` skill is pricing on a placeholder, the plant's own recorded best guess. The number is not shown. Once the real burden rate is confirmed or set in the environment, the item drops off the gaps list.